Inside one chat bubble sits the text `{"type": "tool_use", ...}`, braces and all. The developer of a fishing-charter booking agent wanted to see when Claude checked the tide table, and the eval report gives him unreadable JSON instead.

The Transcripts tab of the claude-api skill's full eval viewer draws whatever the runner's trace writer (the code that saves each conversation) emits, so its layout depends on that format. Correct traces produce a collapsible card for the system prompt, distinct bubbles for user and assistant turns, and separate cards for tool calls and tool results. Wrongly formatted traces show up in three ways: one giant blob, missing turns, or literal JSON like his. The repair belongs in the trace writer, followed by a rebuild of the report. Opening at least two examples afterwards confirms that the tide lookup appears as its own card.